Storing data outside the US affects what a Claude Enterprise organization can do with GitHub repositories in Claude Tag. Such an organization is unable to add a repository to a Bundle, whose write access and read-only lists name repositories that Claude can work with from Slack. An admin planning to use the beta Claude Tag API should account for this before building a flow that grants new repositories. The limit applies because these organizations count among the organizations with restricted changes.